**Exam question with model answer: schemas, strict tools and Zero Data Retention on Claude Platform**

**Question (8 marks).** A request to Claude uses structured outputs and also defines a tool marked `strict: true`. (a) State what structured outputs do. (b) Give the feature's Zero Data Retention (ZDR) rating and explain what is and is not kept. (c) Say whether the strict tool is handled differently, and why. (d) Name the platforms other than the Claude API where structured outputs are stable.

**Model answer.**

(a) A developer who needs a predictable JSON shape sends a JSON schema along with the request. Claude's response then follows that schema. The feature is stable.

(b) The rating is "qualified". Neither the prompts nor Claude's outputs are stored. The JSON schema is the one thing cached, for as long as 24 hours counted from its most recent use. Restrictions also apply to Covered Models.

(c) It is handled the same way. Strict tool use, the name for setting `strict: true` on a tool, runs through the same grammar pipeline as structured outputs. The qualified terms therefore carry over in full: a schema cache of up to 24 hours since last use, no storage of prompts or outputs, and the Covered Models restrictions.

(d) Amazon Bedrock; Amazon Bedrock (bedrock-runtime); Claude Platform on AWS; Microsoft Foundry; Claude Models on Google Cloud (Anthropic managed); and Claude Models on Google Cloud (Google managed).

**Marker's notes.** Deduct a mark in (b) if the 24 hours are counted from first use, or if the Covered Models restriction is missing. Part (d) needs both Google Cloud forms for full credit.